Crop-monitoring software for orchards ships through GitHub Actions, and the release step calls Claude. The developer wants deploys from the main branch to run under the project's machine identity, with that arrangement written down in code.

A Workload Identity Federation (WIF) federation rule on Claude Platform expresses this. It binds an issuer (the registered identity provider) to a service account, and JWTs that satisfy `match` can mint tokens acting as `target`. In the Python SDK, authenticated with an `org:admin` OAuth token:

```python
client = anthropic.Anthropic()

rule = client.organization.federation.rules.create(
    name="gha-deploy",
    issuer_id="fdis_01ABCDEFabcdef0123456789XY",
    match={
        "subject_prefix": "repo:my-org/my-repo:ref:refs/heads/main",
        "claims": {"repository_owner": "my-org"},
    },
    target={
        "type": "service_account",
        "service_account_id": "svac_01ABCDEFabcdef0123456789XY",
    },
    workspace_id="wrkspc_01JwQvzr7rXLA5AGx3HKfFUJ",
    oauth_scope="workspace:developer",
    token_lifetime_seconds=600,
)
```

The `subject_prefix` names the repository and its main branch, and `claims` names the repository owner. `workspace_id` enables the rule in that workspace. OAuth callers can only create rules whose `oauth_scope` is `workspace:developer` or `workspace:inference`.